Someone raised a spending cap overnight, and Tomas cannot tell whether the CI pipeline or the Terraform job did it, because both share one credential for the Claude apps gateway. He also wants to replace that credential without breaking either job.

Admin API keys in the gateway's `gateway.yaml` are named static keys, sent as `x-api-key`. Each has an `id`, which appears in the audit log as `admin-key:<id>`, so every key is attributable. Giving each job its own entry separates them in the log:

```yaml
admin:
  write_keys:
    - { id: terraform, key: "${GATEWAY_ADMIN_WRITE_KEY_TF}" }
    - { id: ci,        key: "${GATEWAY_ADMIN_WRITE_KEY_CI}" }
```

The Terraform job now audits as `admin-key:terraform` and the pipeline as `admin-key:ci`. The keys are an array so that they can be rotated: Tomas adds the new key, rolls the clients over to it, and then removes the old one. Every `id` must be unique across `read_keys` and `write_keys`.